The code template in the create-viz skill, part of the Data Analyst plugin in Anthropic's knowledge-work-plugins repository, begins by setting a professional style and creating a figure of size 10 by 6. It always includes a bold 14-point title and 11-point labels for both axes.

```python
import matplotlib.pyplot as plt
import seaborn as sns

plt.style.use('seaborn-v0_8-whitegrid')
sns.set_palette("husl")

fig, ax = plt.subplots(figsize=(10, 6))

ax.set_title('Clear, Descriptive Title', fontsize=14, fontweight='bold')
ax.set_xlabel('X-Axis Label', fontsize=11)
ax.set_ylabel('Y-Axis Label', fontsize=11)
```

The chart-specific code goes between the figure creation and the title.